**Our Entra tenant lets users consent to apps themselves. Can I stop that just for Claude's Microsoft 365 connector without changing the tenant-wide setting?**

Yes. Require assignment on **M365 MCP Server for Claude**, the enterprise application that represents Anthropic's remote Microsoft 365 connector for Claude Desktop on 3P. Once an app requires assignment, Microsoft Entra accepts only administrator consent for its permissions, even when your user consent settings would normally let people approve them on their own.

The order matters. With the setting on, only assigned users can get a token for the app, so add everyone who uses the connector first and enable the requirement afterward. This control covers the connector service at `microsoft365.mcp.claude.com`. For write actions on a FedRAMP or GovCloud deployment, contact your Anthropic representative.